**Q: My integration test hands an API key straight to the Anthropic SDK client constructor, but the CI runner also exports federation variables and `ANTHROPIC_PROFILE`. Which one gets used?**

The key you passed to the constructor. A constructor argument, whether an API key, an access token or credentials, overrides every environment variable and profile. The SDK walks this list and stops at the first source that produces a credential:

1. A constructor argument.
2. `ANTHROPIC_API_KEY` or `ANTHROPIC_AUTH_TOKEN`.
3. The configuration profile named by `ANTHROPIC_PROFILE`.
4. The Workload Identity Federation variables: `ANTHROPIC_FEDERATION_RULE_ID`, `ANTHROPIC_ORGANIZATION_ID` and `ANTHROPIC_IDENTITY_TOKEN_FILE` or `ANTHROPIC_IDENTITY_TOKEN`.
5. The active profile.

To make the test exercise federation, drop the constructor argument and check that rows 2 and 3 supply nothing.